**`claude plugin validate` and a mod's type declarations**

`claude plugin validate` is a command to run on a mod, the kind of Claude Code plugin whose functions are called on events. Pair it with the type declarations that Claude Code writes beside the mod. Between them, they show the events and methods your Claude Code version offers and what Claude Code reads from your code. Mod authoring takes v2.1.287 or later.